One client of an architecture-firm proposal generator prefers to supply its own encryption key, and the developer handling the request can't find anywhere in the Claude Console to add it. She is tempted to create the workspace now and deal with the key later.

She should wait. With Enterprise Frontier Safeguards (EFS) on Claude Platform, customer-managed keys are optional, and the key can be the platform's or a customer's. Access to them can arrive a day after EFS access itself. To check, she opens the Data retention page (platform.claude.com/data-controls/retention) and selects **Organization**. Both registering the key and creating the workspace are on hold until **Encryption keys** appears there.

If a day passes and **Encryption keys** is still missing, she asks the Anthropic account team or contacts support.